**One transcript retention period for every Claude Code machine**

An organization that wants all its computers to keep Claude Code transcripts for the same length of time needs a way to set the period and a way to verify it. The period goes in managed settings as `cleanupPeriodDays`. Verification comes from telemetry: collect the `retention_sweep` event over OpenTelemetry and confirm that each machine sweeps with that value. Certain paths fall outside the sweep, and the data there is kept until someone removes it.